**Why `opus` or `sonnet` may resolve to an unexpected model on Google Cloud**

A team running Claude Code through Google Cloud's Agent Platform (the service previously called Vertex AI) may find that the `opus` or `sonnet` alias points at a model older than the latest release, or at one that isn't turned on in their project. This happens because aliases with no pin follow Claude Code's own built-in default for Agent Platform. Administrators who deploy to several people avoid the problem by fixing each alias to an exact version before rollout, which is called pinning model versions.